The numbers 32, 32 and 64 size the random strings in Python: `secrets.token_urlsafe(32)` for both `state` and `nonce`, and `secrets.token_urlsafe(64)` for the PKCE code verifier. `create_s256_code_challenge(code_verifier)`, imported from `authlib.oauth2.rfc7636`, turns the verifier into `code_challenge`. With your app's `CLIENT_ID` and `REDIRECT_URI`, and `AUTH = "https://auth.claude.com"`, they are encoded like this:

```python
query = urlencode({
    "response_type": "code", "client_id": CLIENT_ID,
    "redirect_uri": REDIRECT_URI, "scope": "openid email",
    "state": state, "nonce": nonce,
    "code_challenge": code_challenge, "code_challenge_method": "S256",
})
url = f"{AUTH}/oauth/authorize?{query}"
```

The result is the authorization URL for Claude Platform's Sign in with Claude beta.